On-demand compaction is the kind that Anthropic recommends by default: use it wherever it is available. With it, the developer sends a request and Claude summarizes the older turns on the server. The other server-side kind on the Claude API, compaction at a token threshold, lets the API trigger the summary instead. Both are in beta, and the on-demand kind covers more of the common use cases.